`environments.get` is sufficient for inspecting an environment's work on Claude Models on Google Cloud (Anthropic managed). It authorizes reading the work queue (`GET /v1/environments/{environment_id}/work`), a single work item (`GET /v1/environments/{environment_id}/work/{work_id}`) and queue statistics (`GET /v1/environments/{environment_id}/work/stats`). The IAM role `roles/claude.viewer` holds it and can make these reads. It does not extend to `GET /v1/environments/{environment_id}/work/poll`, which requires `environments.processWork` despite using the GET method.